# Design note: distributing a Claude Code plugin alongside an SDK

**Goal.** People who install our SDK should be able to get its Claude Code plugin, called `deploy-helper` in this note, by name.

**Approach.** We publish the plugin in a marketplace, the JSON catalog from which Claude Code installs plugins. Our installer then either runs or prints two commands, in this order:

```bash
claude plugin marketplace add <source>
claude plugin install <name>@<marketplace>
```

**Alternative considered.** The `--marketplace` option folds both steps into one. The shell form, `claude plugin install deploy-helper --marketplace your-org/your-marketplace`, requires Claude Code v2.1.292 or later. The in-session form, `/plugin install deploy-helper --marketplace your-org/your-marketplace`, requires v2.1.275 or later. We keep the two commands in the installer and mention the shortcuts with their version requirements.

**Access.** The marketplace lives in a git repository, and whoever can clone that repository can install from it. Making the repository private would make the marketplace private, which would limit installs to people with clone access. The repository therefore has to be reachable by every SDK user we want to serve.

**Updates.** We can't assume that users pick up new releases on their own, because auto-update is off by default for a marketplace we run ourselves. A user can ask for a release from the shell:

```bash
claude plugin update deploy-helper@your-marketplace
```

That refreshes the marketplace, and the new copy is installed when the plugin's version has changed. With auto-update turned on, Claude Code does the same thing after a delay once a session has started. Our release announcements will include the update command.